Twenty minutes into a trading-strategy backtest, a brief API overload makes a request fail. The Python research assistant gives up after a couple of retries, its loop exits, and the backtest is thrown away.

The backtest is an async tool call on the Claude Messages API: the app answered it with a `running` result and planned to send the outcome later. The SDK's default is to retry a failed request 2 times. Anthropic's example Python loop for async tools raises that, with a client that retries a failed request up to 10 times, so a short overload doesn't end the loop while a call is running.

Those 10 retries usually take under a minute, or longer if the API says how long to wait. If the last one also fails, or the SDK doesn't retry the error, the example loop ends and stops the running work.